**We're on Microsoft Entra ID. Should I register `http://127.0.0.1/callback` for terminal login to our self-hosted Claude Managed Agents server, like the standard setup?**

Entra ID takes a different redirect URI. When you register the native ("public") application that developers log in through, enter `http://localhost/callback`. Developers then add the flag `-listen localhost:0` to the `cma-server-admin login` command, which they run from the top of the extracted archive with the server's URL.

The other requirements for the application stay as they are for any provider: it has no client secret, and it uses the authorization code grant with PKCE. Tell your developers about the flag, since each of them has to include it when logging in.